Customer separation in a workspace-per-customer design on Claude Models on Google Cloud (Anthropic managed) is only as reliable as the application's choice of workspace ID. The code has to send the correct ID for the customer that it is serving. That responsibility falls on the application because workspaces sharing one Google Cloud project divide resources into groups without restricting who is able to manage, use, or read them.